**Q: Where in claude.ai does the key for the Plugins API come from? And can I commit it to our private repo, since it's tied to one person's login anyway?**

The Claude Enterprise Plugins API uses an Enterprise Admin API key, and your organization's primary owner is the one who creates it. In claude.ai, the owner opens **Organization settings**, then **API**, which is the API settings page at https://claude.ai/admin-settings/api-access.

The key is not tied to a person. It belongs to the organization and goes on working after its creator leaves, so anyone holding a copy keeps a working credential. Do not check it into source control and do not share it. Reading it from an environment variable such as `ANTHROPIC_API_KEY` keeps it out of your code.